The morning after a ski rental shop's developer taught his agent to enter boot sizes into the rental software, the program failed at startup, before a single request went out. The line creating the desktop object threw a configuration error.

That is intended behavior of the computer toolset in the Claude Python and TypeScript SDKs, which is in beta. A driver (the class that operates the desktop) that implements `type`, `key`, or `hold_key` needs a `confirm` callable, the function that approves or refuses each call. Without one, the constructor raises a configuration error. Writing the method was enough to trigger this, because every computer tool a driver implements is on by default.

He has two fixes. To keep keyboard input, he passes a callable:

```python
desktop = MyDesktop(display, confirm=confirm)
```

In TypeScript this is `new MyDesktop(display, { confirm })`. Otherwise, he turns those tools off through `configs`, and the error no longer applies.